Switching clouds changes neither the API nor the release status of Claude's advisory token total for agentic loops. A team might start on the Claude API and later move to Claude Platform on AWS, to Claude Models on Google Cloud in its Anthropic managed or Google managed form, or to Microsoft Foundry hosted on Anthropic or on Azure. In all six cases the call goes to the Messages API and the status is Beta. What the team must recheck is model support, which differs by platform for this feature, known as task budgets.